Tailoring instructions, tools, and access to how each team works was what won over Carvana's SVP of Engineering and Analytics, Alex Devkar, when Claude Tag launched. He also appreciated that the product had Anthropic behind it "from hosting and authentication to the underlying infrastructure." The feature that mattered most to him packages those instructions, tools, and access rights for one team's use case and places them in a single Slack channel. Claude Tag calls that package a bundle.